The two-window comparison in the Claude Cookbook's context engineering notebook (March 20, 2026) views one unmanaged research run under two context window sizes. On a 1M-token window, as Claude Sonnet 4.6 and Claude Opus 4.6 provide, the run completed but was exposed to context rot (degraded recall as the window fills) and to prefill latency that grows with context length. For the 200K-token window of earlier Claude models, the notebook clipped the same token trajectory: identical up to the turn that crossed 200K, then a hard stop.